**A coworker says MCP tunnels on Claude Platform are generally available, so we can just switch one on for our internal MCP server. True?**

Not yet. MCP tunnels on Claude Platform are in research preview, and you have to request access at https://claude.com/form/mcp-tunnels before trying them.

The feature does fit your case. A tunnel lets Anthropic's back end reach an MCP server inside a private network with no inbound port opened. A connector called cloudflared dials out from your network, and requests arrive over that connection.

Check which product your coworker has in mind, too. MCP tunnels in Claude Enterprise have their own separate documentation, so follow that material if Claude Enterprise is what you use.